A newly hired clinical professor has installed Claude for Law School Clinics, the legal-clinic plugin from Anthropic's claude-for-legal repository, and wonders whether she should begin by going through its onboarding walkthrough herself. She shouldn't. The audience for the `/ramp` skill is students, and professors don't run it.

Her command is `/cold-start-interview`, written in full as:

```
/legal-clinic:cold-start-interview
```

This is how the professor sets up the clinic. The order matters because `/ramp` teaches from what the professor uploads during that setup: the handbook, the filing guides and the local rules. Once she has finished the cold-start interview, her students can run `/legal-clinic:ramp` and be taught from her clinic's materials. If a student runs it earlier, the skill sends that student back to the professor.